Context can be summarized partway through a Claude Managed Agents session on Amazon Bedrock, a step called compaction. A client connected to the beta endpoint `GET /anthropic/v1/sessions/{session_id}/events/stream` learns that this happened from a dedicated event, timestamped in `processed_at`. The type to look for is `agent.thread_context_compacted`.